**Q: A friend insists that the system prompt behind Claude Fable 5.2 in the Claude apps is a secret that people have to trick out of the model. Is that so?**

Your friend is mistaken, since Anthropic publishes it. The system prompt that Claude Fable 5.2 uses on claude.ai and in the Claude apps has its own page among the release notes in the Claude Platform documentation, at https://platform.claude.com/docs/en/release-notes/system-prompts/claude-fable-5-2. Keep its scope in mind as you read: the published text is the one for claude.ai and the Claude apps. Don't confuse it with the system card, a separate document that holds safety evaluations and deployment decisions for Claude Fable 5.2 and Claude Mythos 5.2.